Picking an older model such as `claude-sonnet-4-6` or a newer one such as `claude-sonnet-5-6` leaves a developer with the same release status when defining an agent: beta. The status is uniform across models and attaches to the feature itself. That feature is the agent configuration in Claude Managed Agents, the versioned resource that is created once and referenced by ID whenever a session starts.